**Stopping an interrupted tool call from running again**

Suppose a pause cut off a command that deletes files in a self-hosted Claude Managed Agents session. The interruption isn't necessarily final: after you unpause the agent, the next message can lead to that call running again against the same `/workspace` in a sandbox. If it must never run, the preventive action is to archive the session, which is permanent, so copy its files beforehand.